**PowerShell guidance on Windows in Claude Code 2.1.359**

Claude Code's PowerShell guidance on Windows was improved in version 2.1.359, released January 5, 2027. With it, Claude is less likely to turn non-English text into `?` when it replaces text in UTF-8 files that have a BOM (byte order mark). The update does not repair files that were already changed.